**When every fallback credit retry fails, my Python loop ends silently and I never see an error. How do I fix that?**

Re-raise on the last attempt. Number the attempts from 1 so that the final index equals the list's length:

```python
numbered = enumerate(attempts, start=1)
for index, (retry_messages, retry_token) in numbered:
    try:
        response = send("claude-opus-4-8", retry_messages, retry_token)
        break
    except anthropic.BadRequestError:
        if index == len(attempts):
            raise
```

`attempts` is an ordered list of `(messages, token)` pairs, and `send` is your wrapper around `client.beta.messages.create` with `betas=["fallback-credit-2026-07-01"]`. The loop breaks on the first success. A 400 error, raised as `anthropic.BadRequestError`, moves it to the next pair unless none remain, in which case the caller receives the error. Fallback credit is the Claude API beta that discounts a retry carrying a refusal's token.